**Q: New to IP admin here. It looks like `/ip-legal:portfolio` shows me when a renewal is due but won't tell me whether it's worth renewing. Is that intended?**

That is by design. The portfolio skill in the ip-legal plugin of Anthropic's claude-for-legal repository does not decide whether to renew an asset. It treats renewal as a business call that turns on questions such as whether the mark is still in use, whether the patent is still valuable, and whether the domain still matters. The skill's part is to surface the deadline and the cost. The decision belongs to the business and the attorney.